Testers of a remote-team calendar app on Claude Opus 5.6 say the screen feels dead while a lookup runs. The developer is about to hard-code filler messages, having discarded everything in the Claude Messages API response except the function call.

The discarded part is often what users need. With `tool_choice` at `auto`, Claude Opus 5.6 often comments on what it is doing in a `text` block before the `tool_use` block that requests the tool:

```json
{
  "role": "assistant",
  "content": [
    {"type": "text", "text": "I'll help you check the current weather and time in San Francisco."},
    {"type": "tool_use", "id": "toolu_01A09q90qw90lq917835lq9", "name": "get_weather", "input": {"location": "San Francisco, CA"}}
  ]
}
```

Displaying that text helps users understand what Claude is doing and makes the exchange more conversational. It appears often rather than always and its wording varies, so the app should show it when present without depending on its format.